**`MessageBatchIndividualResponse`**

`MessageBatchIndividualResponse` is the Claude API object that describes one line of a Message Batch results `.jsonl` file. It does not represent the response as a whole. The object has two fields: `custom_id`, a string identifying the request, and `result`, a `MessageBatchResult` giving the processing result for that request. A line for a canceled request has this shape:

```json
{"custom_id": "request-1", "result": {"type": "canceled"}}
```